**`plugins.create`, `plugins.retrieve` and `plugins.update` in the Anthropic TypeScript SDK**

`client.beta.organization.plugins` is the beta resource that manages an organization's plugins. `create({ ...params })` sends POST /v1/organizations/plugins. `retrieve(pluginID, { ...params })` sends GET /v1/organizations/plugins/{plugin_id}. `update(pluginID, { ...params })` sends POST /v1/organizations/plugins/{plugin_id}. All three methods return a `BetaPlugin`, and only `create` is called without a plugin ID.

```ts
await client.beta.organization.plugins.create({ ...params });             // BetaPlugin
await client.beta.organization.plugins.retrieve(pluginID, { ...params }); // BetaPlugin
await client.beta.organization.plugins.update(pluginID, { ...params });   // BetaPlugin
```